**Worked example: following a bug fix through Devin**

Suppose a developer hands Devin, Cognition's AI software engineer, a two-line description of a bug. Each stage below illustrates a point that Cognition CEO Scott Wu made in a Q&A with Anthropic.

**Environment.** Devin uses VM (virtual machine) sandboxing, which Wu said Cognition has rebuilt many times. Getting the VM ready quickly is "a really hard problem," in his words, because spin-up is only part of it. The agent also needs the latest code, the latest dependencies, and the right repos.

**Understanding the request.** Two lines leave much unsaid. Wu noted that users systematically under-specify tasks and have context the agent doesn't, so an agent must clarify, ask the right questions back, and infer intent correctly. A wrong starting point would send the whole trajectory off course.

**Doing the work.** The model can draw on the PR (pull request), the commit history, codebase files, and clarifying questions. Cognition routes across multiple models, and Wu gave three reasons Claude models suit this autonomous, long-horizon work: they follow through on long-running tasks, they use tools intelligently (including judging when to use one at all), and, more subjectively, they expand a brief description into the details the user meant.

**Reporting back.** Devin sends the PR with a screen video recording that shows it clicked through to check the fix. Wu's aim is for the developer to deal in higher-level decisions and trade-offs instead of every detail of the code.

**Outcome.** Wu defined real-world success as a well-scoped ticket coming in, the agent shipping it, and the PR getting merged. Customers hold Cognition to that bar, he said.